# Design Note: Sizing Transcript Batches for Claude Haiku 5.5

**Situation.** A summarizer packs meeting transcripts into prompts of about 90,000 tokens and receives about 2,000 output tokens, as counted on Claude Haiku 4.5. The team plans a move to Claude Haiku 5.5.

**Rates, in USD per million tokens (MTok).** Haiku 5.5 is the one model in Anthropic's price list whose rates change with prompt size.

| | Haiku 4.5 | Haiku 5.5, up to 100,000 tokens | Haiku 5.5, over 100,000 tokens |
| :-- | :-- | :-- | :-- |
| Base input | $1 | $0.10 | $0.50 |
| 5-minute cache write | $1.25 | $0.125 | $0.625 |
| 1-hour cache write | $2 | $0.20 | $1 |
| Cache hit or refresh | $0.10 | $0.01 | $0.05 |
| Output | $5 | $0.50 | $2.50 |

Relative to Haiku 4.5, the lower tier is a tenth and the upper tier is half. Crossing 100,000 prompt tokens multiplies every rate by five, output included.

**Risk.** Claude 4.7 and later models and Claude Mythos Preview tokenize text differently from Claude Sonnet 4.6 and earlier models, producing approximately 30% more tokens. A 90,000-token batch could become roughly 117,000 tokens and land in the upper tier.

**Estimates per batch, without caching.**

- Haiku 4.5: 90,000 input and 2,000 output tokens cost $0.10.
- Haiku 5.5, one prompt: about 117,000 input and 2,600 output tokens cost about $0.065.
- Haiku 5.5, two prompts of about 58,500 tokens with the same total output: about $0.013.

**Decision.** Split each batch in two wherever the transcripts can be summarized independently. Because the real increase varies with content and workload shape, set the batch limit from token counts observed on Haiku 5.5 and not from the 30% figure.